An engineering lead has a new hire starting on Monday. She has used Claude Code for months and would like to hand over a guide to getting up to speed, but she has no time to write one from a blank page.

Claude Code 2.1.101 added a command for this purpose, `/team-onboarding`. It generates a teammate ramp-up guide, a document to help a colleague get started. She types it in Claude Code:

```
/team-onboarding
```

The guide is generated from your local Claude Code usage. That makes the choice of who runs the command matter: when the lead runs it, her own months of local usage are the material it draws on. She can then pass the resulting guide to the new hire.